**Code review: summarizing Claude Design activities from the Compliance API in Python**

This function turns items from the `data` array of GET `/v1/compliance/activities` into one-line summaries.

```python
def summarize(a):
    t = a.get("type")
    if t == "design_project_updated":
        return f"type is now {a.get('project_type') or 'project'}"
    if t == "design_systems_migration_started":
        covered = a.get("project_types") or "nothing"
        whole = not a.get("omits_unsupported_files")
        return f"covers {covered}; all files kept: {whole}"
    if t == "design_project_statement_accepted":
        return f"member saw {a.get('project_count') or 0} projects"
```

**First branch.** On `design_project_updated`, `project_type` is present only when the update changed the type, and it then holds the new value: "project", "template" or "design_system". The fallback mislabels a template that was only renamed. Print `updated_fields` instead, which names the changed fields, such as "name", "description", "project_type" or "design_systems".

**`covered`.** The `project_types` array lists the kinds of project that a migration to claude.ai artifacts covers, any of "design_system", "template" and "project". It is empty on activities recorded before the field existed, so "nothing" is the wrong label for an empty array. Use "not recorded".

**`whole`.** `omits_unsupported_files` is true in one case: the member who started a whole-organization migration chose to publish projects without the files a claude.ai artifact cannot hold, where only those files kept a project from being published whole. It is otherwise absent, also on activities that predate it. Files can be left out in other ways that the field does not record, so "all files kept" cannot be derived from it.

**Last branch.** This activity comes from members at HIPAA organizations. `project_count` is the number of projects on the migration's list when the member chose, and the member's page may have shown more. The field is absent where there was no list, which differs from zero.